A script loops over thirty chess games, sends each to a Claude-powered move annotator, and prints the commentary to the terminal. Its author scrolls through the output after every prompt change and still can't say which version is better.

He has two of the three parts that make up an eval of a Claude-powered application:

1. **Input examples.** His thirty games fill this role.
2. **A way to run the app against each input.** His loop does this.
3. **A way to grade each output.** This part is absent.

Without grading, the script produces text to read and no measurement. All three parts are needed for it to count as an eval. `/claude-api build-eval` builds one with all three, and it stops to get his explicit approval on two of them, the inputs and the grading method, before building on them.